**I'm planning a migration from Claude Opus 5.5 to Claude Opus 5.6. They share rate limits, so flipping all traffic in one deploy should be safe?**

The shared RPM, ITPM, and OTPM limits are only part of the picture. The Claude API also applies ramp limits, which cap how fast your organization's token usage on a model can grow, and every model has a ramp limit of its own. A sharp jump in usage on Opus 5.6 can return 429 errors even while you're under your token rate limits.

Shift heavy traffic across gradually. On the Messages API, a ramp-limit 429 has `error.details.error_code` set to `ramp_limit_exceeded`. If you see it, wait at least the `retry-after` seconds and hold traffic at a level where requests succeed before increasing it again.